# From a personal Console account to a nightly cost report

A developer working alone in Claude Console wants a scheduled job that pulls spend from the Usage and Cost Analytics API (beta). The first attempt stalls, because an individual Console account has no way to create an Admin API key. The route forward has three stages.

**Stage 1: get an organization.** Open the Organization settings page in the Claude Console (`platform.claude.com/settings/organization`) and set one up. Someone whose company already has a Claude Console organization can use the Admin API with that organization instead. A claude.ai Team plan does not help here, since the Admin API isn't available to organizations on that plan.

**Stage 2: decide how the job authenticates.** A Console organization accepts a Console Admin API key or another Admin API credential. Two designs follow from that.

- *A dedicated key.* The nightly job gets a key of its own, kept in a secrets manager and rotated on a regular schedule. Giving the Console Admin API key an expiration when you create it turns rotation from a habit into something enforced.
- *Workload Identity Federation.* A rule with the `org:admin` scope lets the job run on short-lived tokens, leaving no long-lived key to leak.

**Stage 3: hand the credential to the tool.** For a key, set `ANTHROPIC_API_KEY`. For an access token, set `ANTHROPIC_AUTH_TOKEN` and make sure `ANTHROPIC_API_KEY` is unset, because the SDK and the `ant` CLI choose the key if they find both.

The job can then read cost in USD from `GET /v1/organizations/analytics/cost`.